A ski resort's staffing assistant was meant to consult a stronger model three times at most. After a day-long chat with a manager, the bill showed far more consultations than three.

The assistant uses the advisor tool (Messages API, beta header `advisor-tool-2026-03-01`), where an executor model calls an advisor model, with this definition:

```json
{"type": "advisor_20260301", "name": "advisor", "model": "claude-opus-5-6", "max_uses": 3}
```

The integer `max_uses` caps advisor calls within one turn. It is not a conversation total, so a chat with many turns can exceed three. Once a turn reaches the cap, further calls return an `advisor_tool_result_error` with `error_code: "max_uses_exceeded"`, and the executor proceeds without more advice. The request does not fail.

One exception applies. If a turn is resumed with a resumption token (Resumable Messages, in beta), the cap counts per request, and that single turn can go beyond `max_uses` calls.